`curl` and web fetch tools are the fallback for reading Claude Platform docs. They come into play in two cases: the Claude Platform docs MCP server's tools are not available in the session, or a call to one of them fails. Docs URLs ending in `.md` return Markdown, so this command retrieves the Pricing page in that format:

```
curl https://platform.claude.com/docs/en/about-claude/pricing.md
```

An agent should try the fetch rather than assume it is blocked.